Integration and Synthesis is Phase 9 of the Skill 9 Meta-Framework in the scientific-problem-selection skill of Anthropic's Bio-Research plugin. It runs Skill 8 and takes about 3-5 days. The researcher reviews all outputs from Skills 1-7 and builds a cohesive narrative from them. The phase produces a 4-6 page Integrated Project Plan, a 3-slide presentation, a 1-page summary, a script for a 1-minute elevator pitch, and living documents for ongoing use, such as the decision tree and the risk matrix.